A usage report from the Usage and Cost Analytics API (beta) shows which user profile IDs, the `uprof_` values for end customers, actually reached Anthropic. It works for the Claude API and Claude Models on Google Cloud (Anthropic managed). Call the usage endpoint for a short, recent range such as one day, leave out `time_bucket_width`, and set:

```text
group_by[]=user_profile_id
limit=1000
```

Because the API is in beta, check which beta header and credentials it requires.